Omar, an analyst, pulls result files from a remote Linux server through Claude Desktop. He notices that downloads from the same server behave differently on his personal laptop and on his company laptop, although nobody configured downloads on either machine.

The key that governs file downloads from an SSH host or from Windows Subsystem for Linux (WSL) is `remoteFileDownloads`, and its unset meaning depends on the device. Where a Claude Desktop profile or policy exists, an unset key means `limited`, even if the profile leaves the local configuration in place. In Claude Desktop 6.6395.0 or later, an unset key means `all` on a device where the app finds no profile, policy, or other sign of an administrator.

Omar's company laptop has a profile, so it gets `limited`. An administrator who wants another value can set `remoteFileDownloads` in the profile.